Every time Dana asks Claude Code to debug her shell aliases, it stops to ask whether it may look at her `.zshrc`. She has approved it a dozen times and wants the answer remembered.

The setting for that is `permissions.allow`, an array of permission rule strings naming the tool uses Claude Code approves without asking. It is unset by default.

```json
{
  "permissions": {
    "allow": ["Read(~/.zshrc)"]
  }
}
```

Any settings file can hold it: user, project, local or managed. Dana's `.zshrc` is personal, so `~/.claude/settings.json` suits it. The project file carries a condition: Claude Code applies `allow` rules from a project's `.claude/settings.json` only once she has accepted the workspace trust dialog for that folder. A matching `deny` or `ask` rule also wins, since Claude Code evaluates those first.